**Two releases, three weeks apart**

For his company's engineering retrospective, a product manager named Arjun drafts a timeline and writes that Claude gained the ability to call functions on the same day its mid-2024 Sonnet model shipped. A colleague flags the line.

These were separate releases. Tool use, the Claude API feature in which Claude constructs a request for a tool and the client runs it and returns the result, became generally available on May 30, 2024. Claude 3.5 Sonnet became generally available later, on June 20, 2024. Arjun's timeline needs two entries, with tool use first. The slip is an easy one to make: in the recorded evaluation run of the Claude Cookbook's Retrieval Augmented Generation guide (July 2, 2024), a generated answer put both releases on June 20, 2024, and was marked incorrect for it.